Archive Federation Rule, the beta Claude API endpoint `POST /v1/organizations/federation_rules/{federation_rule_id}/archive`, clears the workspace targeting of the rule that it archives. Two fields of the federation rule are emptied: `workspace_id`, which is the legacy workspace binding, and `workspace_ids`, the list through which a rule is enabled for workspaces. A federation rule binds an external OIDC identity to Anthropic and mints tokens scoped to a workspace.